**Can two calls edit one file at once?**

Two calls that modify the same files may run simultaneously, and they may just as well run without overlapping. A design can't assume either outcome, because shared files don't prevent simultaneous execution and the API gives no guarantee of overlap for any pair of calls. Those are the concurrency terms for calls in a Claude Managed Agents session with async tools, which are in beta.